Step 3 of the clinical-trial-protocol skill, in Anthropic's anthropics/healthcare repository, has four prerequisites. All are waypoint files, the files under `waypoints/` that carry work from earlier steps:

- `waypoints/intervention_metadata.json`, which must contain the `protocol_template` field from Step 2
- `waypoints/01_clinical_research_summary.json`
- `waypoints/02_protocol_foundation.md`, which holds Sections 1-5 from Step 2
- `waypoints/02_protocol_metadata.json`, which must show `step_2_status: "completed"`

Step 3 builds protocol Sections 6-7 on these inputs.